Priya, an engineering manager, has inherited a morning briefing agent from a colleague who changed teams. She wants to know where its timing, memory and cost limit are set, and what it is told when it wakes up.

The agent comes from the daily-brief quickstart in Anthropic's `anthropics/claude-quickstarts` GitHub repository, which runs as a scheduled deployment on Claude Managed Agents. Her answers are in one file, `agents/daily-brief/deployment.md`. It defines which agent runs, where, when, with which memory and under which spending cap.

The file has two parts. The YAML frontmatter, between the two `---` lines at the top, holds the settings: `name`, `agent`, `environment_id`, `schedule`, `vault_ids`, `resources` and `budget`. The body below the frontmatter is the first message of every run, and it begins "Write today's brief."